Ivan manages two collections for a construction firm's search tool: short one-page notices, and long project reports in which sections constantly refer to and depend on one another. He tested having Claude write a locating note for each passage of the notices, saw little change in results, and is ready to call the approach useless.

His test used the collection least likely to show a gain. The approach is contextual retrieval, from Claude Academy's "Claude with Amazon Bedrock" course: Claude adds context to each chunk (passage) before it is stored for retrieval. It may not bring dramatic improvements with simple documents. It becomes increasingly valuable as documents grow more complex, with intricate cross-references and dependencies between sections. Ivan should try it on the project reports, sending each chunk to Claude with its report and indexing the returned context together with the chunk.